**Code review question: a helper retries Claude's `pause_turn` up to five times and returns the last response. What can go wrong for callers?**

Two things. First, `pause_turn` signals that a Claude Messages API server-tool loop reached its iteration limit, and if all five requests come back paused, the helper returns a response that is still paused. Callers should check `response.stop_reason` rather than assume the turn ended.

Second, the last response contains only the final part of the turn. What came back in the earlier, paused responses isn't in it. A caller that displays the whole turn, or that continues the conversation afterwards, needs those paused responses as well, so the code has to keep them and not just the return value.